Two coordinators at a disaster-relief charity sometimes click the same button in the internal console at once, whether to switch a Claude setup on for a Slack channel or to switch it off. The developer wonders what the second click does.

In the Claude Tag API, a Bundle (the setup) is attached to a channel or workspace at most once. A second attach request creates no duplicate: it returns `200` with the existing Bundle target, the record of that attachment. The console can treat it as an ordinary success.

Detaching differs, because a repeated detach request returns `404`. The console should expect that status on a double click instead of alarming the second coordinator. The Claude Tag API is in beta, and only Claude Enterprise organizations can use it.